Restricting a Claude Managed Agents (beta) workflow run to agents you created means stopping the workflow from defining new ones, which it is allowed to do by default. The restriction comes with a requirement: one or more agents have to be listed in `workflows.predefined_agents`, or the API returns a 400. The switch is `workflows.inline_agents` in the `multiagent_20261001` block, changed from its default `{"type": "enabled"}` as shown here, with the dots standing for the listed agents:

```text
workflows: {"type": "enabled", "predefined_agents": [...], "inline_agents": {"type": "disabled"}}
```